**What do I pip install to get Anthropic's MCP conversion functions in Python?**

Install the Anthropic Python SDK with its `mcp` extra:

```bash
pip install "anthropic[mcp]"
```

That extra contains the client-side MCP helpers, the functions that convert Model Context Protocol (MCP) tools, prompt messages and resources into Claude API types when you manage your own MCP client connection. Check your interpreter first, because the `mcp` extra requires Python 3.10 or later. Once it is installed, the helpers are imported from the `anthropic.lib.tools.mcp` module.